# Design note: one agent loop for four context strategies

The Claude Cookbook notebook on context engineering (published March 20, 2026, written in Python with the Anthropic SDK) compares three ways to manage a long-running agent's context. Compaction summarizes the window, tool-result clearing drops old tool outputs, and memory stores notes outside the window. All three, plus a baseline without context management, go through one function, `run_research_session`, and only its arguments change between runs.

```python
def run_research_session(
    initial_prompt: str,
    *,
    context_management: dict | None = None,
    betas: list[str] | None = None,
    memory_handler=None,
    max_turns: int = 12,
    label: str = "session",
    verbose: bool = True,
) -> SessionResult:
```

**Request settings.** A supplied `context_management` dict is forwarded under the same name in the Messages request, and beta features are forwarded as `betas`. The presence of betas also selects the client method: `client.beta.messages.create(**kwargs)` with them, `client.messages.create(**kwargs)` without them.

**Tool list.** Every session starts from a copy of `BASE_TOOLS` (`search_files`, `read_file` and `record_finding`). The memory tool joins only if the caller passes a handler, which leaves baseline, clearing and compaction runs without it:

```python
MEMORY_TOOL_SPEC = {"type": "memory_20250818", "name": "memory"}

tools = list(BASE_TOOLS)
if memory_handler is not None:
    tools.append(MEMORY_TOOL_SPEC)
```

**Memory execution.** The application carries out memory commands itself. When a response contains a `tool_use` block named `memory`, the loop calls `memory_handler.handle(call["input"])` and returns the value to Claude in a `tool_result` block, exactly as it does for a file read. The same argument therefore decides both whether the tool is offered and which code answers its calls.